Someone who wants Claude to work with data from Indonesia's stock market, and with their own holdings as well, can add a plugin from the Claude marketplace that covers both. The market side comes from the Indonesia Stock Exchange (IDX), which also goes by Bursa Efek Indonesia or BEI. The personal side is the portfolio and watchlist kept in the user's account with the service. That plugin is called Invezgo.